An insurance firm built an internal claims-summary helper on Claude and is shutting down the Amazon S3 bucket behind it. The retention period for the last data has ended, several more days have passed, and a few objects still sit under `media/`.

For customer-owned storage with Enterprise Frontier Safeguards (EFS, in beta) on Claude Platform, `slab/` and `media/` must be empty before the storage destination, Anthropic's record of the bucket, is deleted. That applies at the top of the bucket and under `safeguards-data/`. With the waiting period over, the developer can remove the stragglers, using deletes that specify no version ID.

The prefixes aren't empty yet at that point. The bucket keeps versions, and old versions and delete markers count as contents. The lifecycle rules clear them at least 3 days after each delete, so the developer waits for that before deleting the storage destination.